**`time.time()` and `time.monotonic()` side by side: redundant?**

*Tempted to delete one of these from the Linked billing token refresher. Same thing, surely?*

Keep both, since each has its own job in the Python sample (Claude Platform OAuth, beta):

```python
issued_at = int(time.time())
started = time.monotonic()
```

`issued_at` is captured before the request goes out. After a successful refresh, it is added to the lifetimes in the response to give expiry times in Unix seconds for the customer's access token and refresh token:

```python
expires_at=issued_at + body["expires_in"],
refresh_expires_at=issued_at + body["refresh_token_expires_in"],
```

`started` never reaches the stored record. It measures elapsed time for the second request, the single resend allowed after a lost answer. When `time.monotonic() - started` exceeds `SECOND_REQUEST_DEADLINE_SECONDS` (4), the sample skips that resend and raises `RefreshOnHoldError`.